**Q: Do I just generate a key and start calling `/v1/compliance/*`, or is there an earlier step?**

There is an earlier step: enable the Claude Compliance API for your organization. After that, create a credential, either a Compliance Access Key (with scoped permissions) or an Admin API key.

The key type matters. Both can read the Activity Feed when they carry the `read:compliance_activities` scope, but chats, files, projects, and session transcripts require a Compliance Access Key. A standalone Claude Console organization, one with no parent organization, uses Admin API keys.

Two platforms are exceptions. Claude Platform on AWS and Claude Models on Google Cloud (Anthropic managed) organizations don't create these keys. They read the Activity Feed with the platform's own credentials and base URL (on Google Cloud, the base URL without the workspace).